**Q: I'm new to comps sheets. When Claude builds one with the Market Researcher plugin from Anthropic's financial-services repo, what goes at the very top?**

A three-row header block. The comps-analysis skill of the Market Researcher agent plugin, in the anthropics/financial-services repository, tells Claude to open a comparable company analysis ("comps") spreadsheet like this:

```
Row 1: [ANALYSIS TITLE] - COMPARABLE COMPANY ANALYSIS
Row 2: [List of Companies with Tickers] • [Company 1 (TICK1)] • [Company 2 (TICK2)] • [Company 3 (TICK3)]
Row 3: As of [Period] | All figures in [USD Millions/Billions] except per-share amounts and ratios
```

Row 1 carries the title, row 2 lists the companies and tickers separated by "•", and row 3 gives the period and units. The skill's stated reason is immediate context: anyone opening the file knows what they are looking at, when it was created and how to interpret the numbers.